`Custom connector` is the option in a Claude Tag access bundle for connecting anything that has an API. When you add a connection to the bundle with `Add`, you either pick a service or use `Custom connector`. The connection then appears among the bundle's connectors, and its `Edit` control can narrow what Claude Tag may do through it, by HTTP method and by path.